**Showing Claude what its memory directory holds**

A listing that goes at most 2 levels deep, skips `node_modules` and files beginning with `.`, and pairs each path with a readable size (`5.5K`, `1.2M`) tells Claude which memory files exist. Each line is the size, a tab character (written `\t` below), then the path, beneath a header. This is the recommended output for a client-side handler when the Claude API memory tool's `view` command targets a directory.

```text
Here're the files and directories up to 2 levels deep in /memories, excluding hidden items and node_modules:
4.0K\t/memories
1.5K\t/memories/customer_service_guidelines.xml
2.0K\t/memories/refund_policies.xml
```